**The catalog layer in MCP progressive discovery**

The catalog layer is the first of three layers (catalog, inspect, execute) in a common Model Context Protocol (MCP) progressive discovery design. The host exposes a small set of meta-tools for searching capabilities. One is `search_tools`, which accepts a natural-language query and returns matching tool names with one-line descriptions only.

```typescript
search_tools({ query: "update salesforce record" })

→ [
    { name: "salesforce_updateRecord", description: "Update fields on a Salesforce object" },
    { name: "salesforce_upsertRecord", description: "Insert or update based on external ID" }
  ]
```